An engineering manager, Kwame, switches off the publishing feature of his team's coding assistant at midday, while several developers have sessions open since morning. He wants to know whether those open sessions can still use it. One developer also asks why the option to stop being prompted sometimes disappears.

The feature is Artifacts, and Claude Code 2.1.327 answers both questions. The release changed the Artifact tool to refuse calls once settings turn Artifacts off, and this holds in sessions already running too. The morning sessions are covered along with new ones.

As for the missing option, the Artifact publish prompt stopped offering "don't ask again" in certain places. It no longer appears in subagents (helper agents), nor after a background task result, someone else's message or a compaction of the conversation. The developer who noticed its absence was probably in one of those situations.